`request_too_large` is the error that the first-party Claude API returns, with HTTP status 413, when a request goes over the maximum size for its endpoint. The maximum request sizes are:

| Endpoint | Maximum request size |
| --- | --- |
| Messages, Token Counting | 128 MB |
| Message Batches API | 256 MB |
| Files API | 500 MB |
| Sessions, Agents, Environments (beta) | 32 MB |

These values apply to the first-party Claude API, and cloud platforms have different limits.